**How to add a table to an S&P Global tear sheet**

The tear-sheet skill in the partner-built S&P Global plugin (GitHub repository anthropics/financial-services) forbids custom docx-js styling code. Claude is told to copy the skill's exact component functions into the generated Node script, because those functions enforce the style that the skill's Style Configuration prose only documents. For tables, the function is `createTable(headers, rows, options)`.

1. Write the column titles as an array of strings.
2. Write the body as an array of string arrays, one inner array per row.
3. Choose options if they are needed. `fontSize` defaults to 17 half-points, or 8.5pt. `accentHeader` changes the header row from a D6E4F0 fill with black bold text to the ACCENT fill 2E75B6 with white text.
4. Call the function. The figures here are illustrative.

```javascript
const table = createTable(
  ["Fiscal year", "Revenue ($M)", "Growth"],
  [["FY2024", "4,916", "(2.3%)"]],
  { accentHeader: true }
);
```

The rest of the formatting is fixed inside the function. The table spans 100% of the width. Body rows alternate between white and F2F2F2, with odd-indexed rows shaded, and the fills use `ShadingType.CLEAR`. Each cell has a single size-1 CCCCCC border on all four sides and margins of 40 at top and bottom and 80 at left and right.

Alignment is decided cell by cell. A body cell moves to the right only if it lies outside the first column and passes the internal `isNumeric` test, which removes commas, dollar signs, percent signs and parentheses and then requires a non-empty number. Above, "4,916" and "(2.3%)" align right, while "FY2024" stays left.